`account_status`, a field inside `external_user_details` on a Claude Platform user profile, holds your own decision about an end customer's account. It's separate from `enforcement_status`, which Anthropic sets. With the Anthropic Python SDK, and the profile's `uprof_` ID in `profile_id`, a suspension is recorded like this:

```python
client = anthropic.Anthropic()

profile = client.user_profiles.update(
    profile_id,
    external_user_details={"account_status": "suspended"},
    metadata={"trial_cohort": ""},
)
```

The empty string in the same call deletes the `trial_cohort` metadata key.